A placeholder, in the Compliance API's daily Security posture check, is a record that stands in for something one of the two compared sources lacks. The check compares the attestation activities that your security information and event management (SIEM) system has stored from the Activity Feed with the Security posture endpoint's current results. Either side can be missing something, because the feed can deliver late and the endpoint keeps no history. You keep placeholders apart from your stored activities.